**`SharePrivilege`, `getSharePrivilege` and `setSharePrivilege`**

`SharePrivilege` is an enum imported from `@zoom/videosdk` that describes who may share a screen in the Zoom Video SDK for Web. `Unlocked` means anyone can share, `Locked` means only the host can share, and `OneParticipant` allows one sharer at a time. On the media stream, `getSharePrivilege()` reads the current value, while `setSharePrivilege` changes it and is available to the host only. The partner-built Zoom plugin in anthropics/knowledge-work-plugins gives this example:

```javascript
import { SharePrivilege } from '@zoom/videosdk';

const privilege = stream.getSharePrivilege();

await stream.setSharePrivilege(SharePrivilege.Unlocked);     // Anyone can share
await stream.setSharePrivilege(SharePrivilege.Locked);       // Only host can share
await stream.setSharePrivilege(SharePrivilege.OneParticipant); // One at a time
```